**Looking things up during an on-call shift**

Marcus is a site reliability engineer who was paged about failures in a service he doesn't know well. He needs to look around first: which team and project are involved, which releases exist, and what the errors say.

The Sentry connector for Claude, listed in the Claude marketplace, includes a group of lookup tools suited to that stage. Nine of them begin with `find_`: `find_organizations`, `find_teams`, `find_projects`, `find_issues`, `find_releases`, `find_tags`, `find_errors`, `find_transactions` and `find_dsns`.

Three more sit alongside them: `whoami`, `get_issue_details` and `get_event_attachment`.

For Marcus, the names line up with his questions. Teams and projects are covered by `find_teams` and `find_projects`, releases by `find_releases`, and the failures by `find_errors` and `find_issues`. The tool `get_issue_details` concerns the details of an issue.